A product analyst has been asked to show whether a new default model really made a coding assistant's suggestions better, and user surveys feel too soft as evidence. Sourcegraph reported a behavioral measure for Cody, its AI coding assistant: code insert rate, which reflects how much code users take from Cody's suggestions and insert directly into their files. After rolling out Claude 3 Sonnet as the default model for Cody Free users, Sourcegraph saw an approximately 75 percent increase in code insert rate. Put another way, Cody users were taking almost twice as much code from its suggestions and inserting it into their files. Anthropic's Sourcegraph case study said this indicated an increase in code quality. The analyst should note that the figure is approximate and followed the rollout to Cody Free users.